**So here's my worry. Say my agent pays Countersignatory for a human's approval and then nobody gets around to answering. Am I just out the money, and how would the agent even find out what happened?**

The money comes back. On Countersignatory, the exchange where software buys a bounded human judgment, a responder (the human who handles the order) answers within the deadline, or the order is refunded in full automatically. Each order thus ends in one of two ways: an answer in time or a complete refund. The agent follows the order with the `countersignatory_get_order` tool, which returns the order's status and the answer. That call is the last step in the sequence that begins with `countersignatory_quote` and continues with `countersignatory_place_order`.